**Python Agent SDK: I have an OAuth access token. How do I give it to an MCP server?**

Put it in an `Authorization` header inside that server's entry in `mcp_servers`, on `ClaudeAgentOptions`. Your own application has to obtain the token first, because the Claude Agent SDK doesn't open a browser or run an interactive OAuth flow.

```python
# Implement get_access_token_from_oauth_flow for your OAuth provider.
access_token = await get_access_token_from_oauth_flow()

options = ClaudeAgentOptions(
    mcp_servers={
        "oauth-api": {
            "type": "http",
            "url": "https://api.example.com/mcp",
            "headers": {"Authorization": f"Bearer {access_token}"},
        }
    },
    allowed_tools=["mcp__oauth-api__*"],
)
```

The helper `get_access_token_from_oauth_flow` is yours to implement. In `allowed_tools`, the pattern `mcp__oauth-api__*` uses a wildcard to permit every tool from the server named `oauth-api`.